# Glossary: terms met in a first Claude API call

**`ant auth login`.** The command that signs you in through `ant`, the Claude API's command-line tool. It launches your browser. On the first sign-in you pick an organization, a step that appears only for people who belong to more than one, and then you pick a workspace. This is the recommended way to authenticate for local development.

**Access token.** The token that comes from a CLI sign-in. Running `ant auth print-credentials --access-token` prints it, so a tool such as cURL can call the Claude API without an API key.

**Bearer header.** The header that carries the access token on a cURL request to the Messages API. The shell substitutes the token into it:

```bash
-H "Authorization: Bearer $(ant auth print-credentials --access-token)"
```

**`x-api-key`.** The header used on that same request when the credential is an API key:

```bash
-H "x-api-key: $ANTHROPIC_API_KEY"
```

**Workload Identity Federation.** The authentication to set up, in place of a CLI sign-in, when the code runs in CI or on a server that has an identity provider.

**`usage`.** The object in a Messages API response that holds token counts, as `input_tokens` and `output_tokens`. A sample call to `claude-opus-5-6` with a one-sentence question reported 21 input tokens and 305 output tokens.

**`stop_reason`, `stop_sequence`, `stop_details`.** Three top-level fields of a Messages API response. In that sample call, `stop_reason` was `"end_turn"`, while `stop_sequence` and `stop_details` were both `null`.